Users at a university department can't get Claude Desktop to finish setting up SSH remote sessions on a newly built login server. The administrator, Kwame, asks one of them for the text under **View details** on the error card and receives the code `[NO_INSTALL_RESULT]`.

This install error means that the install step on the host printed no result. One cause is a home directory mounted `noexec`, a mount option that prevents programs on that filesystem from running. Kwame therefore looks at how the SSH users' home directories are mounted on the host, and finds that the new server's template set that option.

A `noexec` home directory is one cause and not the only possible one. The same mount option is also among the causes of `[SERVER_NOT_RUNNABLE]` and `[SETUP_DIR_NOEXEC]`.